**Entering a session with the Zoom Video SDK for Linux**

To get into a session, whether by joining it or creating it, an app built on the Zoom Video SDK for Linux gathers three values: the session's name, the name the user will go by, and a JWT. The Zoom plugin's video-sdk skill shows them placed in the `sessionName`, `userName` and `token` fields of a `ZoomVideoSDKSessionContext`. An `IZoomVideoSDKSession*` comes back when that context is handed to the `IZoomVideoSDK` method `joinSession`.

```cpp
// ctx is a ZoomVideoSDKSessionContext with sessionName, userName and token set
IZoomVideoSDKSession* session = video_sdk_obj->joinSession(ctx);
```